**Serving the Claude Cookbook agent from a template-based sandbox**

One way to get a URL for the Claude Cookbook's Claude Agent SDK research agent is to turn `hosting/Dockerfile` into a sandbox template and drive it from Python. The entrypoint script's `serve` command runs with `background=True`, and `get_host(8000)` returns the address. Conversations are kept only when storage is mounted at `/data`. The provider here is E2B, through the `Sandbox` class in its `e2b` package:

```python
from e2b import Sandbox
sbx = Sandbox(template="research-agent")
sbx.commands.run("./hosting/entrypoint.sh serve", background=True)
url = sbx.get_host(8000)
```